A project-management copilot needs to reach two kinds of service. Its issue tracker is exposed as an MCP server, while a command-line tool expects a key in an environment variable. The developer wonders whether one mechanism can hold both secrets.

A vault in Claude Managed Agents (beta), which groups one end user's credentials, accepts both categories. MCP credentials come in three types: `mcp_oauth`, `static_bearer` and `wag`. The second category, environment variables, uses the type `environment_variable` and covers the command-line tool.

For the tracker, the MCP credential is keyed by `mcp_server_url`. When the agent connects to a server at that URL while the session is running, the token is injected automatically. The developer's part is to set `mcp_server_url` to the address that the agent connects to and to reference the vault when creating the session.